Two requests land on a systems administrator's desk the same morning. The data team wants Claude usage in Excel, PowerPoint, Word, and Outlook flowing into its dashboards. Accounting wants to know what to bill each department. He wonders whether one tool handles both.

Claude for M365 offers a tool suited to each. For the data team, the Claude Enterprise Analytics API supplies per-user, per-surface, and per-organization aggregates that feed a BI or reporting pipeline; its reference guide documents endpoints, request shapes, and aggregation windows. For accounting, he downloads CSV exports of Team and Enterprise plan usage from the admin console's usage analytics dashboard, which include per-seat and per-surface spend suitable for chargeback.

Both answers assume staff sign in with their Claude accounts directly. Under a third-party platform or LLM gateway, he would look to the cloud provider's billing console and the gateway's logging.